Archived certificates do not show up by default when the Anthropic Terraform provider lists a tunnel's certificates. Getting them into the results means switching on an optional boolean whose default value is false. On the `anthropic_beta_tunnel_certificates` data source, that switch is called `include_archived`, and the block below turns it on for one tunnel.

```hcl
data "anthropic_beta_tunnel_certificates" "with_archived" {
  tunnel_id        = "tnl_..."
  include_archived = true # defaults to false
}
```